Base64 data and Files API `file_id` references are the fallbacks for a developer whose organization blocks linked PDFs. The block is set by an admin in the Claude Console and makes requests fail when their `document` block points to a PDF by URL. Such a failure can be recognized by its error code, which reads `organization_media_urls_disabled`.